**If I try Claude Pro and decide it isn't for me, do I have to wait for some specific window to cancel?**

There is no window to wait for. A Claude Pro subscriber can cancel the paid plan at any time on deciding not to continue. Canceling is something you need to do yourself, because Pro subscriptions, monthly or annual, are set by default to renew automatically when each billing period ends.

Instructions for canceling a paid Claude plan are at https://support.claude.com/en/articles/8325617-how-do-i-cancel-my-paid-claude-subscription. Claude also still has a free version that requires no paid subscription, available to people physically located in a supported region.